Support engineers who use Nadia's Claude Code plugin forget what the status command expects after its name, and they get asked for permission to use the same tool on each run. She has been answering both complaints in a pinned chat message.

Entries in the `commands` object map of `plugin.json` accept four optional fields beside the required `source` or `content`. `description` is a string shown for the command. `argumentHint` is a string shown after the command name, such as `[file]`. `model` is a string that sets the command's default model. `allowedTools` is an array of strings naming tools that the command may use without prompting.

```json
{
  "commands": {
    "status": {
      "source": "./commands/status.md",
      "description": "Show the current deployment status",
      "argumentHint": "[env]",
      "allowedTools": ["Bash"]
    }
  }
}
```

The hint answers the first complaint and `allowedTools` the second.